# Worked example: tracing a reporting agent's inputs into Terraform state

Suppose you manage a reporting agent with the Anthropic Terraform provider (beta). It has a system prompt, a custom tool, a skill, and a vault credential. State is the plain-text record that Terraform keeps of what you configure, so it helps to follow each input and see what lands there.

The skill is an `anthropic_skill` with two `file` blocks:

```hcl
file {
  path   = "report-style/SKILL.md"
  source = "skills/report-style/SKILL.md"
}

file {
  path    = "report-style/notes.txt"
  content = "Lead with the weekly total."
}
```

`source` names a file on disk, while `content` is text written in the configuration. Each block sets exactly one of them.

| Input | What state records |
| --- | --- |
| Agent system prompt | The full text |
| Custom tool schema | The full schema |
| Memory content, if you manage any | The full text |
| `SKILL.md`, given as `source` | Only its hash |
| `notes.txt`, written as `content` | The sentence itself |
| Vault credential secret | Nothing (write-only) |
| A deployment's GitHub repository token | Nothing (write-only) |

The two files belong to one skill but are stored differently. Moving the text of `notes.txt` to disk and switching that block to `source` would leave only a hash for it too.

The last two rows have a consequence. A write-only value goes to the API without being stored, and the API never returns secrets, so Terraform can't tell when you supply a different one. Every write-only argument therefore has a companion ending in `_wo_version`. If the credential's secret is in `token_wo`, change `token_wo_version` whenever a new token should be sent, such as after a rotation.